The brand manager at a travel-booking company, Annika, signs off on every place the company logo appears. Engineering wants to submit the company's app for listing with Anthropic and asks whether the logo could show up there. It could. Under the Anthropic Software Directory Terms, submitting grants Anthropic a non-exclusive, royalty-free, worldwide license to display the submitter's name, trademarks, logos, and other branding materials associated with the software in Directories, the term for any Anthropic directory, repository, surface, or similar offering. The stated purpose is wider than labeling the listing: Anthropic may display these materials to identify and promote the software, the Directories, and the Anthropic Services, to its users and to the public. Annika should approve the submission knowing that the logo can be displayed in Directories for all three purposes, with no royalty paid.